**Writing a schema for Claude's key and bucket webhook events. Do I add `workspace_id` or `reason` under `data`?**

Neither. For these organization webhook events (beta, Claude API), `data` holds `type`, `id` and `organization_id`:

```json
"data": {
  "type": "external_storage.failed",
  "id": "estrg_01SDCCSbTxrXDpWc1phhtcfK",
  "organization_id": "org_011CZkZBj9RsYd3wNcHvKq6t"
}
```

An `external_key.*` event has the same three fields, with the `ekey_` ID of a customer-managed encryption key in `id`. It names no workspace, since several workspaces can use one key. An `external_storage.*` event identifies the customer-owned bucket but doesn't say why it failed or which workspaces use it.

To find affected workspaces, list them with `include_default=true` and match the ID against `external_key_id` for keys, or the `external_storage_id` fields under `inference_data_privacy` for buckets.